A finance student reading a company preview notices a gross margin percentage and wonders whether it was looked up or worked out. In the appendix of S&P Global's earnings-preview-beta report template, from the plugin in anthropics/financial-services, a derived figure shows its formula, links each input to that input's own reference entry, and is labeled "S&P Capital IQ (calculated)". Gross margin is gross profit divided by revenue:

```html
<span class="formula"><a href="#ref-3" class="data-ref">Gross Profit $XX.XB</a> / <a href="#ref-1" class="data-ref">Revenue $XX.XB</a> = XX.X%</span><br>
<span class="src-label">S&P Capital IQ</span> (calculated)
```

Year-over-year revenue growth works the same way: the difference between the two quarters' revenue, divided by the comparison quarter's revenue. The student can click any input to reach its entry and redo the arithmetic.